# Review: a custom MCP transport proposal

A pull request adds a custom transport for the Model Context Protocol (MCP), targeting revision 2026-07-28. Its behavior, in pseudocode:

```text
1. on connect: client sends initialize, server opens a session for the connection
2. server may send a JSON-RPC request; client sends back a JSON-RPC response
3. cancellation: not described
```

**Line 1.** A connection-scoped session opened by an `initialize` handshake comes from earlier MCP revisions. A custom transport for this revision **MUST** preserve the per-request metadata model, along with the JSON-RPC format and the message patterns. If older peers have to be supported, detect the counterpart's era and fall back for them; detection mechanics are specific to each transport binding.

**Line 2.** Server-initiated requests were also allowed only in earlier revisions. In 2026-07-28 a binding **MUST** deliver requests and notifications from client to server, and responses and notifications from server to client. Those are the only directions: a server never initiates a JSON-RPC request, and a client never sends a JSON-RPC response. A transport cannot add a direction either, because it is a binding. It governs framing, delivery, the carrying of request metadata, and the signaling of cancellation and termination, while meaning and message patterns belong to the core protocol.

**Line 3.** Each binding defines how a client abandons an in-flight request. The standard ones differ: a stdio client sends a `notifications/cancelled` notification, and a Streamable HTTP client closes the response stream of that request. The protocol-level cancellation rules don't change between transports, so only the signal needs to be chosen here. A custom transport **SHOULD** document its cancellation pattern, together with connection establishment and message framing.

**Verdict:** changes requested on all three lines.